Kenji, a computer science student building a study-group app on Zoom, is puzzled. If someone steals the short approval value on its way back to his app, what stops them from using it?

PKCE (Proof Key for Code Exchange) stops them, as the Zoom plugin's PKCE guide in Anthropic's knowledge-work-plugins repository explains. Before authorization, the app creates a random secret, the `code_verifier`, and sends Zoom only its SHA256 hash, the `code_challenge`.

Suppose an attacker intercepts the authorization code and tries to exchange it. Zoom asks for the `code_verifier`. The attacker does not have the original verifier, so the token exchange fails. The legitimate app then exchanges the code with the correct verifier and gets the tokens. Kenji's job is to keep the verifier secret and include it as `code_verifier` in the POST to `https://zoom.us/oauth/token`.